Once a Model Context Protocol (MCP) server has been added to Claude Code with pre-configured OAuth credentials, such as the client ID and secret of an app registered in the server's developer portal, you can check that those credentials are in place. The check takes the server's name as its argument, and the command for it is `claude mcp get`:

```bash
claude mcp get <name>
```